The Civitatis plugin for Claude can check live availability for a tour or activity. The check works by date and by time slot, and it includes options for adults and for children. Two of the plugin's seven tools carry availability in their names: check-availability and check-availability-batch.